Presence, citation, factual accuracy and next actions are kept separate in the briefing that one Claude marketplace skill prepares, and that briefing is linked to evidence. The skill comes in the instruction-only plugin AI Visibility - Automations.app, whose listing on claude.com covers visibility across AI assistants. Its identifier in the plugin's list of included skills is ai-visibility-executive-report.